Luis needs his Agent SDK agent to call an internal API and fetch from a private repository, so he pasted the tokens into the agent's container. It works, but anything the agent runs can now read those secrets.

The recommended approach for Claude Code and Agent SDK deployments is the proxy pattern. Luis runs a proxy outside the agent's security boundary, the line that separates the agent's environment from more trusted components. The agent sends its requests without credentials. The proxy adds the credentials and forwards each request to its destination, whether an API, a repository or a cloud service. The tokens can then come out of the container.

For HTTPS services other than the Claude API, the proxy can add credentials only if it terminates TLS or if the agent reaches it through an MCP server or custom tool.